**How to score suppliers for a SKU with StockPilot's `supplier-selection` skill**

The `supplier-selection` skill from Anthropic's StockPilot workshop gives Claude a fixed procedure for ranking the suppliers of one product, identified by its SKU.

1. **Collect the candidates.** Read `/mnt/user/data/supplier_catalog.csv` and keep the rows for the SKU. Each row supplies `supplier_id`, `unit_price` and `min_order_qty`.
2. **Add supplier attributes.** Join those rows to `/mnt/user/data/suppliers.csv` on `supplier_id`, which brings in `lead_time_days` and `reliability`.
3. **Normalize.** Rescale price and lead time across the candidates with min-max normalization, so that each falls on [0,1] with 0 as the best value. Leave reliability unchanged, since it already runs on [0,1] with higher being better.
4. **Score and pick.** Apply this formula and take the highest result:

```
score = 0.5 × (1 − norm_price) + 0.3 × (1 − norm_lead_time) + 0.2 × reliability
```

The skill's example script starts the first two steps with `csv.DictReader`, building a list of catalog rows filtered by SKU and a dictionary of suppliers keyed by `supplier_id`:

```python
import csv
sku = "SKU-0057"
catalog = [r for r in csv.DictReader(open("/mnt/user/data/supplier_catalog.csv")) if r["sku"] == sku]
suppliers = {r["supplier_id"]: r for r in csv.DictReader(open("/mnt/user/data/suppliers.csv"))}
# join, normalize, score, sort — print the winner as JSON
```

The final comment lists the work left to write: join, normalize, score, sort and print the winner as JSON.

Two conditions limit the top score's authority. Supplier-specific overrides, which record quirks missing from the catalog data, are applied after scoring. When the order has been flagged expedite, the score is ignored altogether.